A developer at a translation agency runs a Go service that asks Claude for very long drafts. Some responses stop at a limit before they are finished, so she wrote a loop that pastes the partial text back in and asks for the rest.

Resumption covers this case. The Anthropic Go SDK (anthropic-sdk-go) added support for it in version 2.27.0 on 2026-12-22, together with server timeouts. To continue a response that stopped at a limit, she sends the `resumption-2026-10-08` beta and enables `resumption`. The `server_timeout_minutes` parameter sets how long the server works on a request.

The same release changed a beta type. There, `stop_details` became a union, meaning that it can hold one of several types. Her code that handles refusals has to check the type of `stop_details` before it reads a refusal's fields.